**`chatSessionRetentionDays` when `desktopHome` is `standard`**

`chatSessionRetentionDays` should not be set alone in Claude Desktop on 3P (third-party deployments) when `desktopHome` is `standard`. That value turns on Unified Claude, where chats and tasks share one view. An administrator who uses `chatSessionRetentionDays` under it should also set the task retention period, because that period is the one that covers new conversations that are tasks.